**I use Brave. Does Claude Code's Chrome integration need actual Google Chrome?**

Brave is fine. Despite the name, the Claude Code browser integration accepts Google Chrome, Microsoft Edge, or another Chromium-based browser, with Brave, Arc, Vivaldi, and Opera as examples.

Whichever browser you pick, it needs the Claude in Chrome extension at version 1.0.36 or later, which you get from the Chrome Web Store. If you installed the extension a while ago, check that its version meets that minimum. The browser isn't the only prerequisite: you also need Claude Code itself, a direct Anthropic plan (Pro, Max, Ultra, Team, or Enterprise), and a sign-in through `/login`.